**Once I hold a Sign in with Claude refresh token, I'm the only one who can cut it off, correct?**

That's a mistaken assumption. A refresh token, which lets your app obtain a new ID token without sending the user back to Claude, belongs to a sign-in connection. Either side can end that connection: your app can, and so can the user. Design your back end knowing the user may end it on their own, even though they approved the `offline_access` scope earlier and you stored the `refresh_token` with their `sub`. Sign in with Claude is a Beta Service, and its behavior can change during the beta.